A team lead reviewing a Windows video app finds caption logic spread across many files and wants it gathered in one place with a small set of calls.

The partner-built Zoom plugin in Anthropic's knowledge-work-plugins repository shows such a design in its Video SDK Windows example on live transcription. A C++ class, `TranscriptionManager`, wraps the feature and is constructed with an `IZoomVideoSDK*`, the pointer to the SDK. Its header includes the SDK interface and uses the namespace macro:

```cpp
#include "zoom_video_sdk_interface.h"

USING_ZOOM_VIDEO_SDK_NAMESPACE
```

For control, the class offers `StartTranscription`, `StopTranscription` and `IsTranscribing`. Language settings go through `SetSpokenLanguage`, `SetTranslationLanguage` and `GetAvailableLanguages`, and `SetMessageHandler` registers the app's own function for captions. Four more methods, `OnStatusChanged`, `OnMessageReceived`, `OnOriginalLanguageReceived` and `OnError`, are called from the delegate, the app's class that receives SDK callbacks.